Intake for a housing client at a law school clinic asks what type of housing is involved and what happened. It also goes into the lease and payment, habitability, and the timeline of the matter. Anthropic's Claude for Law School Clinics plugin groups these five topics in a single template for its `/client-intake` skill, the file called `housing.md`.